**The channel-digest command in the Slack plugin**

Among the partner-built plugins in the GitHub repository anthropics/knowledge-work-plugins is a Slack plugin. Its README describes it as the configuration needed to integrate Slack with Cursor IDE and Claude Code, so that agents can search messages, send communications and manage canvases in a Slack workspace through natural language. One of its commands, stored at partner-built/slack/commands/channel-digest.md, is a set of written instructions for Claude. Its description reads "Get a digest of recent activity across multiple Slack channels," and that is its job: one summary that covers several channels.

Input arrives through the placeholder `$ARGUMENTS`, which holds a comma-separated list of channel names. The first instruction is to parse that list into individual names and to strip any leading `#` and any whitespace from each one. A name typed with a hash sign and a name typed without one therefore come out the same.

After parsing, the command works through the channels with two tools, used in a fixed order. Claude is told to call `slack_search_channels` first, which turns the cleaned channel name into a channel ID. It then calls `slack_read_channel` to read that channel's recent messages. The reading step has a ceiling of 50 messages per channel, and the stated reason for the limit is "to keep things manageable." The limit applies to each channel separately, so a request covering three channels could involve reading up to 50 messages from each of the three.